**`GET /v1/compliance/apps/sessions/local/{local_session_id}`**

This Claude Compliance API endpoint retrieves one local session, the record of a session that ran in a product such as Cowork or Claude Code. It has a single path parameter, `local_session_id`, which is a string naming the session to fetch. The response is one session object whose `type` is `"compliance_local_session"`.

```bash
curl https://api.anthropic.com/v1/compliance/apps/sessions/local/$LOCAL_SESSION_ID \
    -H 'anthropic-version: 2026-10-21' \
    -H "Authorization: Bearer $ANTHROPIC_COMPLIANCE_API_KEY"
```